**Q: I'm new to this and a bit nervous. My understanding is that Claude can't post to my LinkedIn through Taplio unless I allow it. Do I have that right?**

You do, according to Taplio. Its listing for the Claude plugin says: "Nothing reaches LinkedIn until you grant Claude permission to schedule or publish." You have two ways to handle a draft. It can wait for you in Taplio, or you can ask Claude to schedule it. So if you ask Claude to draft three LinkedIn posts and give no permission to schedule or publish, Taplio's statement means those drafts do not go out on LinkedIn.